**`Credit balance is too low` in Claude Code**

`Credit balance is too low` has two possible meanings in Claude Code. Your Console organization may have run out of prepaid credits, or Claude Code may be sending your requests with a Console API key when you meant to use your subscription. The error appears in either of these forms:

```text
Credit balance is too low
Credit balance too low · Add funds: https://platform.claude.com/settings/billing
```